The brand-style skill in Anthropic's Small Business plugin instructs Claude never to ask the owner for hex codes, color pickers or file uploads. Its stated reason is that "Branding costs one pasted link or one spoken sentence, nothing more." The owner also doesn't have to supply a brand at all. "Skip" is always an accepted answer, and it means the plugin's pages use the clean house default.